# Questions and answers: where shared Claude Code skills are stored

**Where does a skill go if it should travel with a repository?**
In `.claude/skills`, committed to Git. No sharing method is simpler. Cloning the repository delivers the skill automatically, without an installation step, and a pushed update reaches each teammate at the next pull.

**Where do skills go inside a plugin?**
A plugin is a package of custom functionality for Claude Code. Its project needs a `skills` directory that follows a file structure similar to the `.claude` directory. Each skill gets a folder of its own with a `SKILL.md` file inside:

```
skills/
  performance-check/
    SKILL.md
```

**How do other people get a plugin's skills?**
Distribute the plugin to a marketplace. From there, other users can discover it and install it into Claude Code for themselves.

**Where does an administrator put a skill for the entire organization?**
Organization-wide deployment uses managed settings. The administrator places each skill in `.claude/skills/` inside the managed settings directory, and does so on each machine. On Linux, for example, that is `/etc/claude-code/.claude/skills/`.

**What happens when an enterprise skill and a project skill have the same name?**
The skill deployed through managed settings wins. Enterprise skills take the highest priority and override same-named project skills as well as same-named personal skills. For that reason they are the right home for mandatory standards, security requirements, compliance workflows and coding practices that must not vary across the organization.